Say that one Claude API call behaved oddly and you want to tell Anthropic about it. The detail to include is the request's ID, a string such as `req_018EeWyXxfu5pfWkrYcMdjWG` that the API sends in the `request-id` response header. With the Anthropic TypeScript SDK you don't have to read that header yourself for most methods, because the SDK copies it onto the top-level result as `_request_id`:

```typescript
// message is the object returned by client.messages.create()
console.log(message._request_id); // req_018EeWyXxfu5pfWkrYcMdjWG
```